A help-desk technician supports analysts who use an in-house TypeScript Agent SDK app. When it won't start, he tells everyone to reboot, because the error screen doesn't say whether their login lapsed or they were denied access.

The app's developers can display `startup_failure_reason` from the result message (Agent SDK v0.3.274 or later), setting `CLAUDE_CODE_STARTUP_FAILURE_RESULTS` to `1` in the `env` option to receive every reason. Three values concern these tickets:

- `gateway_signin_required`: the Cloud gateway ended this sign-in.
- `gateway_access_denied`: the managed settings request to the Cloud gateway came back with a 403.
- `org_signin_ended` (Agent SDK v0.3.336 or later): the user's Enterprise Admin Console sign-in has ended, so a retry fails until they sign in again.

For `org_signin_ended`, the technician's instruction to the analyst is to sign in again.